**First time touching HashiCorp Vault. What does the agent server need to know to connect?**

It needs three things: where Vault is, which names it may use, and how to log in. In the settings file of a self-hosted Claude Managed Agents server, those are `address`, `prefix`, and one login method:

```yaml
secret_store:
  type: hashicorp_vault
  address: https://vault.internal:8200
  prefix: cma-server/prod/
  token_file: /run/vault/token
```

Exactly one login method must be set, chosen from these:

- `approle` takes a `role_id` and a secret ID that the server reads from `secret_id_file`.
- `kubernetes` uses the server pod's service account token. It works only on your own Kubernetes install whose server pod has that token, not with the server Helm chart.
- `token_file`, shown above, reads a token that Vault Agent writes while running beside the server.